**Decision guide: running a nightly bulk job on the Claude API**

A job that runs once a night follows hours of quiet with a heavy load. That shape affects the choice between the Messages API and the Message Batches API.

**Using the Messages API.** This route is subject to ramp limits, which cap how fast token usage on a model can grow. A ramp limit comes down after a period of lower usage, so last night's peak may no longer be available tonight. It never falls below a starting amount, even for a model left idle, so a job can begin at a modest rate. Start low, spread requests evenly, and add at most one step per minute, where the step is the growth allowed above the recent per-minute peak. On a ramp limit 429, wait at least the seconds given in `retry-after`.

**Using the Message Batches API.** Ramp limits don't apply here. Batches have their own rate limits, shared across all models: a requests per minute (RPM) limit to all API endpoints, and a cap on batch requests in the processing queue at one time.

| Tier | RPM | Batch requests in queue | Batch requests per batch |
| --- | --- | --- | --- |
| Start | 1,000 | 200,000 | 100,000 |
| Build | 2,000 | 300,000 | 100,000 |
| Scale | 4,000 | 500,000 | 100,000 |

A batch request is one part of a Message Batch, and every one counts toward the queue cap until the model has successfully processed it.

**Choosing.** Batches remove the need to pace token growth, and the planning shifts to queue size. With the Messages API, the job needs a gradual start.